A graded investment thesis is the output of the multi-agent M&A research team in one of Anthropic's Code with Claude workshop samples. To produce it, one agent hands research to four sub-agents that run in parallel, draws on prior-deal lessons held in a memory store, and has the ability to reach Linear via MCP plus a Vault. That agent is the coordinator of Deal Desk, an app built on the Claude Managed Agents API.